Dispatchers at a courier company leave voice notes, and a Go service transcribes them. The session in Claude Managed Agents has been created, but the developer isn't sure how to get the transcribed sentence to the agent.

Input reaches a session as events. In the Anthropic Go SDK, `client.Beta.Sessions.Events.Send` takes the session ID and a `BetaSessionEventSendParams` holding a slice of event unions. A user message is the `OfUserMessage` variant, and its `Content` is a second slice of unions in which `OfText` holds the words.

```go
_, err := client.Beta.Sessions.Events.Send(ctx, session.ID, anthropic.BetaSessionEventSendParams{
    Events: []anthropic.BetaManagedAgentsEventParamsUnion{{
        OfUserMessage: &anthropic.BetaManagedAgentsUserMessageEventParams{
            Content: []anthropic.BetaManagedAgentsUserMessageEventParamsContentUnion{{
                OfText: &anthropic.BetaManagedAgentsTextBlockParam{
                    Text: transcript,
                },
            }},
        },
    }},
})
if err != nil {
    panic(err)
}
```

To follow the agent's reply live, open the session's event stream before this call, since the stream delivers only events that occur after it opens.